**Q: `decode-token` exited 1 with no output on stdout. Should I add `--no-verify` so it works?**

Not as a general fix. When Claude Code's `self-hosted-runner decode-token` subcommand can't fetch the keys from the JWKS endpoint (Anthropic's published set of verification keys) or can't verify the token, it prints the reason to stderr, prints no claims, and exits with code 1. The empty output you saw is that failure behavior, so read stderr to learn which problem occurred.

Pass `--no-verify` only for offline inspection where the JWKS endpoint is unreachable. The endpoint is `https://api.anthropic.com/v1/code/.well-known/jwks.json`. The subcommand belongs to self-hosted environments, which are in public beta on Team and Enterprise plans.